**I always assumed that Claude on a cloud provider is run by that provider. A colleague says Anthropic runs some of those offerings itself. Who's right?**

Your colleague is. Claude's cloud platforms fall into two groups according to who operates them.

Anthropic-operated platforms include:

- Claude Platform on AWS
- Claude Models on Google Cloud (Anthropic managed)
- Microsoft Foundry, on Microsoft Azure

Partner-operated platforms include:

- Claude Models on Google Cloud (Google managed)
- Amazon Bedrock, on AWS

AWS and Google Cloud therefore each appear in both groups, so naming the cloud alone doesn't tell you who operates the service. On Google Cloud, the parenthetical in the name tells the two apart. Feature availability and timing vary by platform, so identify the exact one you use.